Imagine an agent halfway through reviewing an auth module in Claude Managed Agents (beta) when the TypeScript client's connection closes with no error. Reporting the review as complete at that point would be wrong, as it would be after a stream failure. Completion is established by an event the client has actually read, so the client reconnects and keeps listening. The turn is over on `session.status_idle` when `stop_reason.type` differs from `requires_action`, or on `session.status_terminated`. Until then, the call to repeat is `client.beta.sessions.events.stream(session.id)`.